An application built on Claude may occasionally receive an answer that contradicts the material in its prompt, or one that states something false. Either failure can make the application less dependable. Being highly advanced does not make a model immune, and Claude can err in both ways at times. The name for this phenomenon is hallucination.